# Questions and answers: looking up one session with `getSessionInfo()`

**What does `getSessionInfo()` do?** In the TypeScript Agent SDK (`@anthropic-ai/claude-agent-sdk`), it takes a session's UUID and reads the metadata for that session alone, with no scan of the full project directory. It resolves to an `SDKSessionInfo` object.

**What happens with an unknown ID?** The promise resolves to `undefined` if the session isn't found.

**Is the project directory required?** No. `options.dir` supplies the project directory path, and omitting it makes the function search all project directories.

```typescript
import { getSessionInfo } from "@anthropic-ai/claude-agent-sdk";

async function describe(sessionId: string) {
  const info = await getSessionInfo(sessionId, { dir: "/path/to/project" });
  if (!info) return;
  console.log(info.customTitle ?? info.summary, info.gitBranch ?? "no branch");
}
```

**Does a value in `customTitle` mean that a person named the session?** Not necessarily. The field holds a custom title when one was set, for instance through `--name`, `/rename`, the `sessionTitle` output of a hook, or `renameSession()`. In the absence of a custom title, it contains the AI-generated session title if there is one, and it can be `undefined`.

**Why is `fileSize` sometimes missing?** The session file's size in bytes is populated only for local JSONL storage.

**Which other fields may be `undefined`?** Five more can be absent. `firstPrompt` is the first meaningful user prompt, `cwd` is the working directory, and `gitBranch` is the branch at the session's end. `tag` is the user-set tag associated with `tagSession()`. `createdAt` is the creation time in milliseconds since epoch, which comes from the timestamp of the first entry.